**Java SDK, parent key. How do I skip a single child organization in a report by project?**

Name the organizations that you want to keep. On the Claude usage and cost endpoints (beta, header `analytics-usage-cost-2026-08-24`), the parameter is `organization_ids`, spelled `organizationIds` in Java (curl: `organization_ids[]`; php: `organizationIDs`; csharp: `OrganizationIds`; go: `OrganizationIDs`). List the other organizations and omit the one to skip.

This is the fix when a parent organization's report fails with a `400` error because one organization has no access to project tags. Grouping by `claude_project_id` or filtering by `claudeProjectIds` works only if every organization that the request reads has that access, so narrowing the list satisfies the condition.